`@anthropic-ai/sdk/helpers/beta/zod` is the import path of `betaZodTool`, the Anthropic TypeScript SDK's beta helper for defining a Claude tool with a Zod schema. The helper takes a `name`, an `inputSchema`, a `description` and a `run` function. Passing the tool to the beta method `toolRunner()` runs it, and `finalMessage.content` holds the answer.

```typescript
import { betaZodTool } from "@anthropic-ai/sdk/helpers/beta/zod";
import { z } from "zod";

const anthropic = new Anthropic();

const weatherTool = betaZodTool({
  name: "get_weather",
  inputSchema: z.object({ location: z.string() }),
  description: "Get the current weather in a given location",
  run: (input) => `The weather in ${input.location} is foggy and 60°F`
});

const finalMessage = await anthropic.beta.messages.toolRunner({
  model: "claude-opus-5-6",
  max_tokens: 1000,
  messages: [{ role: "user", content: "What is the weather in San Francisco?" }],
  tools: [weatherTool]
});

console.log(finalMessage.content);
```